**What message threads (beta) don't support**

Message threads, the beta Claude Platform feature that stops resending the conversation while a thread lasts, have limits around context management. They do not support compaction on demand, and they do not support most context editing. One form of threshold compaction, meaning compaction at a token threshold, is accepted on three platforms: the Claude API, Claude Platform on AWS, and Claude in Microsoft Foundry.